**Background compaction under preserved thinking**

Background compaction means compacting a conversation off the critical path and swapping the summary into the transcript later. On Claude API models with preserved thinking, including Claude Fable 5.1 and Claude Mythos 5.2, a `thinking` block stays valid only if the system prompt, tools and earlier messages match those recorded in its `signature`. Background compaction fails that check for every turn produced above the swap point, since the thinking in those turns was generated with the full history present. Without the `compact-2026-09-04` beta, the scheme has no append-only client-side form.